**Q: If a request through my Workspace doesn't specify an inference geo, which one applies?**

The Workspace's `default_inference_geo` applies. It is part of the `data_residency` configuration you can send to the Claude API's Create Workspace endpoint, `POST /v1/organizations/workspaces`. The value is either `"global"` or `"us"`, and it defaults to `"global"` when omitted.

One rule constrains it: the default must be a member of `allowed_inference_geos`, the Workspace's permitted geos, unless that setting is `"unrestricted"`. An allowed list of `["us"]` therefore needs a default of `"us"`, while this configuration could use either value:

```json
{
  "name": "Search Team",
  "data_residency": {
    "allowed_inference_geos": ["global", "us"],
    "default_inference_geo": "us"
  }
}
```